Two components appear under "What's included" on the Claude marketplace page at claude.com/marketplace/plugins/steadybit. The first handles a user's first steps after connecting, and the second works through an MCP server to explore systems and run chaos experiments. Their names are get-started and steadybit, and together they make up the included contents of the Steadybit plugin.